**I run IT. My worry is that once staff can build their own apps in Major, I lose any say over what exists and who touches it. Is that the trade-off?**

Major's Claude Marketplace listing says otherwise. It names three controls that give IT authority over what gets built and who uses it. Role-based access is the first, per-tool permissions are the second, and SSO/SCIM is the third, meaning single sign-on along with the SCIM standard for provisioning user accounts. Major, which uses Claude to power its builder and agents, is presented as a platform where anyone at the company can build, with IT in control.